**Reduce Motion on macOS**

The Mac's Reduce Motion setting began to affect Claude Code in version 2.1.353, released December 18, 2026. With the setting on, most animations in Claude Code held still. The release said most, not all. A user who wants the animations back can open `/config` in Claude Code and turn off "Reduce motion".